One hour after last use is the latest point at which the Claude API deletes a conversation, system prompt and tools that it holds in memory under a server-managed encryption key, with nothing reaching durable storage. That retention behavior belongs to message threads, which a `/v1/messages` request uses through `thread`. The feature sits outside HIPAA readiness and outside zero data retention (ZDR), both Legacy and EFS (Enterprise Frontier Safeguards, in beta), while other ZDR-eligible features remain unaffected by its use.